**Why a sold-out size does not move the portal price (commerce-agents)**

If the cheapest size of a product sells out, a catalog that priced only in-stock items would appear to show a price change. Anthropic's commerce-agents backends guide avoids this in the merchant portal by taking the lowest price among all of a product family's variants, in stock or not. Portal stock adds the variants together, and the range of variant prices comes from the pricing context. Shoppers see another figure: the storefront shows a "from" price equal to the cheapest variant currently in stock, and lists the family as available as long as one variant remains.